An in-house employment team planning to hire in a country that is new to the company can begin that planning with one skill from Anthropic's claude-for-legal repository. The work covers collecting intake, framing the EOR (employer of record) vs. entity question, drafting questions for other functions, raising flags particular to that country, and setting up a tracker that persists. In the repository's employment-legal plugin, the skill that opens such an international expansion project is named `expansion-kickoff`.